The postmortem-report skill in the "Ship Your First Managed Agent" workshop tells the agent which tools its sandbox has. Python is installed with matplotlib and pandas, and pandoc and LaTeX are available as well. The skill points out that `matplotlib.backends.backend_pdf.PdfPages` writes multi-page PDFs. It doesn't mandate one route, and says: "Use whichever you can do fastest."